**Code review: Python eval runner for a Claude ticket summarizer**

The pull request adds a runner, the script that feeds each eval input to the application and records one result row per case. In this excerpt, `summarize_ticket` is the team's own production function and `result` is the dictionary it returns.

```python
result = summarize_ticket(case)
row = {
    "usage": result.get("usage", {}),
    "cost_usd": result.get("cost_usd", 0.0),
    "latency_s": result.get("latency_s", 0.0),
}
rows.append(row)
```

**Comment 1: keep the first line.** Calling `summarize_ticket` means the eval goes through the application's real entry point. Your earlier draft assembled its own Claude request inside the script. A rebuilt call like that drifts from production without any warning, and the eval ends up measuring something other than the app.

**Comment 2: remove the defaults.** If a field name is mismatched, these fallbacks write `{}` and `0.0` into the results as though they had been measured. A `cost_usd` of `$0.00`, a `latency_s` of `0.0` or an empty `usage` is almost never genuine. When a case succeeds but lacks a required field, the runner should raise and skip writing the row:

```python
result = summarize_ticket(case)
for field in ("usage", "cost_usd", "latency_s"):
    if not result.get(field):
        raise ValueError(f"missing or empty {field}")
rows.append({f: result[f] for f in ("usage", "cost_usd", "latency_s")})
```

**Comment 3: the plain script is fine.** Another reviewer proposed moving the cases into a framework's schema and reorganizing the repo around it. An eval needs none of that. It should fit the codebase as it stands, and this script already does.